The "Seed documents to read first" block opens the roadmap produced by `research-start`, a skill in Anthropic's legal-clinic plugin. Seed documents are files uploaded by the clinic's supervising attorney. Claude is told to look under `## Seed documents` in the plugin's CLAUDE.md for items whose purpose or filename matches the research area. For each match, the block names the file, says why it matters for the question, and says what it likely covers versus where outside research is still needed. These files are the first lead, and the roadmap still covers statutes, case law areas, secondary sources and search terms.